**Setting `thread` by hand rules out automatic resuming**

A developer who fills in the `thread` parameter directly (`Thread` in the C# and Go SDKs), and doesn't use the thread helper, won't have paused turns continued by the Claude SDK. The same is true of the Message Batches API and of token counting. None of these three cases is covered by automatic resuming, the SDK option of the Resumable Messages beta. For a message thread, using the thread helper is the way to have the SDK resume a turn for you.